AI Fluency for Scientists, the beta course on Claude Academy, has learners build three things. The first is a workspace where Claude already knows their research, so they stop explaining it. The second is an agent that finds the new papers in their field and reports to them every week. The third is a five-task benchmark that shows whether a new model is better at their work.